**Q: Weird one: a skill that loads fine in someone else's agent throws a YAML error in mine. The description line looks totally normal to me. Should I just reject the file?**

Look for a colon in the value first. `SKILL.md` files written for other Agent Skills clients sometimes contain technically invalid YAML that those clients' parsers happen to accept, and the most common problem is an unquoted value with a colon in it:

```yaml
description: Use this skill when: the user asks about PDFs
```

The colon after "when" breaks parsing. Before giving up, consider a fallback that wraps such values in quotes or converts them to YAML block scalars, then retries the parse. It costs little and improves cross-client compatibility. If the YAML is completely unparseable, skip the skill and log the error.